MCP Server Cards are structured metadata documents that describe Model Context Protocol (MCP) servers in a standardized, self-contained format. SEP-2127, a proposal created on 2026-01-21 that reached Final status, introduced them for pre-connection discovery. By reading a card, a client can automatically learn a server's available transports, its protocol versions and its connection guidance, all without establishing a connection to that server.